When someone enters their address on the Claude login screen and no login email shows up, the message may be in the spam or junk folder or in the mail server's quarantine, so those are the places to check. Another login attempt after a few minutes is also recommended. Business, government and .edu accounts may require the IT department to change email security settings. The domain to search for and whitelist is @mail.anthropic.com.